The developer's own server is the secure intermediary in an application that uses Claude on Google Cloud's Vertex AI. A web or mobile app sends the user's input to this server, and the server makes the API request to Vertex AI. Client-side code should never call the API directly. The reason is that API requests require secret credentials, and credentials placed in client code become visible to anyone. The server should be one that the developer controls and secures.